Catering firms use a menu-planning app in two ways: a chat box where chefs type requests to Claude, and a nightly job that tags recipes with no user input. The app's maker would like to sell a plan in which a firm's requests aren't retained, and wonders what Anthropic asks for first.

The feature that fits is zero data retention (ZDR) for end customers, meaning the company's own customers. Some companies can offer it, and only on certain models. The chat box is a promptable offering, because chefs direct the model. Offering ZDR there takes two things: accepting terms and checking which end customers are eligible. The nightly job is a different case. When the people who use a product can't direct or prompt the model, the company's first move is to check whether it needs the terms at all.